A solo founder has several AI models available and no idea which suits which job. He asks where to begin, and how a larger team might make the comparison systematic.

Rocket (Rocket.new), which generates websites with Claude, did it in two stages, according to Anthropic's case study. The process started on Claude's chat interface with CEO and co-founder Vishal Virani. "I ran the same basic prompt across models to see what the output looked like," he said. "I started to understand which model to use for which kind of query, when to use deep thinking mode, and when to turn it off."

From there the team moved to the API and built an internal evaluation tool. In it, engineers run permutation combinations of model settings, score the results side by side, and vet code quality.